Months of notes about seasonal menus and supplier quirks will pile up once a café's ordering assistant starts remembering things between chats. Before building it, the developer wants to know where those notes would live and who decides when old ones are removed.

With Claude's memory tool on the Messages API, the developer decides. Memory storage is client-side: Claude requests operations on files under `/memories`, and the café's application carries them out on its own infrastructure. The tool's zero data retention (ZDR) entry describes it the same way, as client-side memory storage where the developer controls data retention. The tool is ZDR eligible, with restrictions for the models designated as Covered Models.

Cleanup is therefore the application's job. The developer should periodically delete memory files that haven't been accessed in a long time, and cap how large any file can grow.